An insurance-quoting backend is written entirely in Java. Its developers want an agent to run scripts on their own servers, but a search of the Java SDK turns up no ready-made class for collecting and executing the agent's jobs.

For self-hosted Claude Managed Agents environments, the SDK worker helpers (`EnvironmentWorker`, which wraps the poll, dispatch and tool-execute loop, and the poller) exist only in Python, TypeScript and Go. Java, Ruby, PHP, C# and Rust lack them.

The team can run the worker in one of those three languages, for example in Python:

```python
from anthropic.lib.environments import EnvironmentWorker
```

Alternatively, it can use the `ant` CLI:

```
ant beta:worker poll
```

The CLI worker does not mount memory stores, so an agent needing them calls for an SDK worker. On Claude Models on Google Cloud (Anthropic managed), none of these pre-built workers is supported, and a self-written worker calls the Environments Work endpoints directly.